# Plan review: matching Claude for Life Sciences tools to tasks

A research group drafted a list that paired each task with a Claude for Life Sciences tool. Most entries name a connector, a direct link from Claude to an outside platform or database. The reviewer's comments follow each line.

**Draft: "Use ChEMBL to rank drug targets by disease association."**
Change this. Identifying and prioritizing therapeutic targets from disease associations is the job of the Open Targets connector, which reaches the Open Targets Platform. Keep ChEMBL for manually curated data on bioactive drug-like molecules, their biological targets and quantitative activity measurements.

**Draft: "Use ClinicalTrials.gov to read our Medidata platform data."**
These are separate connectors. The Medidata connector links Claude to an organization's Medidata data. ClinicalTrials.gov gives Claude the NIH/NLM registry of 500,000+ clinical studies for searching trials, analyzing endpoints and supporting research operations.

**Draft: "Use PubMed for abstracts only."**
The limit is unnecessary. PubMed gives Claude abstracts and full papers from millions of biomedical research articles and clinical studies. With them Claude can clarify experimental approaches, pick out key findings, judge novelty and applicability, and surface specific papers.

**Draft: "Use BioRender for quality control of our single-cell RNA-seq data."**
Replace the tool. The `single-cell-rna-qc` skill gives Claude the ability to run quality control on single-cell RNA-seq data using scverse best practices.

**Draft: "Figure templates: no tool assigned."**
Assign BioRender here. Its connector searches BioRender's scientific figure templates and icons for relevant content, so that figures come together faster.